**Q: Calling the anthropics/claude-plugins-community CI actions from my workflow. Is a branch name OK in `uses:`? Where are the inputs documented?**

A branch name is not acceptable. Consumers of these plugin marketplace CI actions (`validate-plugins`, `bump-plugin-shas` and `scan-plugins`) must pin `uses:` to a commit SHA, and the documentation in `.github/actions` writes that requirement as "MUST". Guidance on SHA pinning is in `validate-plugins/RELEASING.md`.

Inputs and outputs are covered separately: each action has its own README, which documents what that action accepts and returns. One caution applies to any new dependency on these actions. The main README of anthropics/claude-plugins-community states that the repository is deprecated and that it will be archived and then deleted.